**Restriction on changing `issuer_url` to a shared platform**

The `issuer_url` body parameter of the Claude API's beta Update Federation Issuer endpoint (`POST /v1/organizations/federation_issuers/{federation_issuer_id}`) sets the JWT `iss` value that a federation issuer, a registered external OIDC identity provider, matches against. One kind of change is blocked under a specific condition. Pointing `issuer_url` at a well-known shared platform is rejected while any live rule under that issuer would not constrain tenant identity.